After shipping an invoice schema that has never been sent before, a developer calling Claude Opus 4.5 should expect the initial response to take longer than usual. The extra time comes from the Claude API building a grammar out of that schema, a step that structured outputs require the first time a specific schema is used. This delay is called first request latency, and it occurs on Claude 5.5 and earlier models, Claude Mythos Preview included.